Standard error, usually written stderr, is the stream to watch when looking for the HTTP trace of a Claude API call made with the `ant` command-line tool. A script that records only standard output will miss the printed request and response, since they are written to the other stream. The trace in question is the one produced by the `--debug` flag. Here standard output goes to a file while the trace remains on stderr:

```bash
ant --debug models list > models.txt
```